**`allowed_domains` in the `web_search` config**

`allowed_domains` is an optional list of strings under `tools.agent_toolset_20260401.configs.web_search` in the Anthropic Terraform provider's `anthropic_beta_bedrock_agent` resource, which defines a Managed Agents agent on Amazon Bedrock. When it is set, web search returns only results whose host is one of the listed domains or a subdomain of one. The attribute cannot be combined with `blocked_domains`, the list that excludes hosts.

```terraform
web_search = {
  allowed_domains = ["docs.example.com"]
}
```